Populations is the PingOne area used in the last step of single sign-on setup for Claude. Under Populations, the admin assigns the user population that should access Claude. The admin then enables the Claude application and clicks "Save," which ends the PingOne steps for Team plans, Enterprise plans, and Console organizations.